**I gave Claude Opus 4.8 a web search tool and it mostly ignores it. Isn't providing the tool enough?**

Not always. Claude Opus 4.8 leans toward reasoning over making tool calls, so for scenarios where you want more tool use, you can spell it out. Adjust your prompt to instruct the model explicitly about when to use its tools and how to use them properly. For your web search tool, describe clearly why the model should search and how it should do so.

Prompting works alongside a second lever, the effort parameter, which trades intelligence against token spend. On Claude Opus 4.8, `high` or `xhigh` effort shows substantially more tool usage in agentic search and coding.